`CONNECTORS.md` is a file in Anthropic's product-management plugin, in the knowledge-work-plugins repository. It lists alternative tools for each connector category, beyond the MCP connections (links to outside tools such as Slack or Notion) that the plugin includes. The plugin's README also directs readers to it in two other situations: when they see unfamiliar placeholders, and when they need to check which tools are connected.